**Bedrock offers no way around the 5.6 computer use change**

A team might hope to keep `computer_20251124` by running Claude Sonnet 5.6 or Claude Opus 5.6 on Amazon Bedrock. That fails, because both models reject the earlier computer use tools there as well. Those tools, `computer_20251124` and its predecessors, remain betas across Bedrock, Vertex AI, Microsoft Foundry, the Claude API and Claude Platform on AWS. The replacement for the two 5.6 models is generally available and is sent without a beta header: `computer_toolset_20260801`.